`agents.create()` in Claude Managed Agents creates the persisted, versioned agent that sessions reference, and it has two required fields. `name` is a human-readable label of 1-256 characters. `model` identifies the Claude model, either as a bare ID string or as an object taking `id`, `speed`, `effort` and `inference_geo`. In the TypeScript SDK:

```ts
const agent = await client.beta.agents.create({
  name: "Coding Assistant",
  model: "claude-opus-5-6",
});
```